A cost accountant finds one work order on three rows and asks how many of them are actually repeats. Calling all three suspect would overstate the problem.

The Claude for Manufacturing data-consolidate skill tells Claude to count a duplicate key (Class 8) by the rows that collide at the tab's grain, taking the count from the query. The grain is the set of fields that should identify one row; on `production_output` it is production work order, shift and production day.

The skill's example is WO-88201, which has three rows. Two of them, 509 and 480 good, are both on the 07:00 shift and are the duplicate. The 95 on the 23:00 shift is its own shift. Claude is told to state both figures: how many rows the key has (three) and how many collide (two).